An eval report for a Claude app should be able to work out what a run cost and point out responses that were truncated. Both depend on data captured while the cases run, so the runner has to save that data alongside each case's output. The values to capture, once per test case, are `model`, `usage` and `stop_reason`.